**Is there a `ttl` number of seconds I pass for Claude prompt caching in Rust? I want the entry to live for an hour.**

The one-hour TTL (time to live) is a named value in the Claude API Rust SDK: `CacheControlEphemeralTtl::OneHour`. Build the cache control from `CacheControlEphemeral::new()`, chain `.ttl(...)` with that value, and pass the result where you would otherwise pass `CacheControl::ephemeral()`:

```rust
let system = TextBlockParam::new(long_system_prompt)
    .cache_control(CacheControlEphemeral::new().ttl(CacheControlEphemeralTtl::OneHour));
let message = client.messages().create(params.system([system])).await?;
```

This example marks a system prompt block, with `long_system_prompt` as your text and `params` as your `MessageCreateParams`. Watch the type names: the builder is `CacheControlEphemeral`, which is distinct from the `CacheControl` type used in `CacheControl::ephemeral()`.